**Q: Subpoenas: how does Anthropic's legal plugin treat them?**

The legal-response skill in the Legal Productivity Plugin accepts `subpoena` as an inquiry type for subpoena or legal process responses, but it attaches a firm condition. Such a response "ALWAYS requires counsel review", and templates are starting points only.

The skill also lists four further escalation triggers for this category, which are signs that a templated response should not be used: privilege issues have been identified, third-party data is involved, there are cross-border production issues, or the timeline is unreasonable. The requirement for counsel review holds whether or not any of those four is present.